"The checksum will stop anything dangerous," reasons a developer who wants his Claude-powered car-insurance-quote explainer improved while he is away from the keyboard. He means the harness sha that the Claude API skill's eval runner, `runner-scaffold.mjs`, records when he passes `--approve-harness`.

That sha only tells him whether the files it digests have changed: the runner, any lockfile beside it or in the directory it runs from, and the entries in `_state.json.harness_paths`. It skips `node_modules/` and every file absent from `harness_paths`, so it is a change detector and cannot serve as a security boundary.

When the hillclimb loop (`/claude-api hillclimb`, which adds new variants) allowlists the runner command so rounds can run unattended, that allowlist entry is the security boundary. It is the thing he should review before leaving.